**Can a single request both create a Claude Managed Agents session and hand it a task, with a label so I can recognize it later?**

Yes. Put the first user message in `initial_events`, which sends events at creation and starts the agent loop in the same call. For labeling, the CreateSession body takes an optional `title` string and `metadata` key-value pairs, and it also accepts `async_tools`:

```json
{
  "agent": "agent_abc123",
  "environment_id": "env_abc123",
  "title": "Auth review",
  "async_tools": { "type": "enabled" },
  "initial_events": [
    { "type": "user.message", "content": [{ "type": "text", "text": "Review the auth module." }] }
  ],
  "metadata": { "key": "value" }
}
```

`initial_events` holds at most 50 events and accepts only `user.message` and `user.define_outcome`, not `system.message` or tool results. Validation is all-or-nothing. Send the beta header `managed-agents-2026-04-01`.